**I'm new to this. If I use the accessibility skill in Automations.app's Microsoft Clarity Skills plugin for Claude, does its output count as having tested my site for accessibility?**

It doesn't, and the skill itself keeps those two things apart. The skill is called clarity-accessibility, and the plugin's Claude marketplace listing describes its job as turning behavior signals into accessibility review hypotheses. A hypothesis of this kind is an idea about what deserves review. While producing them, clarity-accessibility distinguishes analytics clues from direct accessibility testing, so a pattern in behavior data is handled as a clue and is not presented as a test result.